**Q: When did Claude Ship come out, and which plans can use it?**

Anthropic announced Claude Ship on November 23, 2026, as a beta. At that announcement it was available for GitHub repositories on two plans, Team and Enterprise. Claude Ship is Anthropic's set of tools for pull requests: it brings together Code Review, which was already generally available, with two new agents in public beta named PR Steward and Claude Approvals. So the requirements stated at launch were a GitHub repository and a Team or Enterprise account, and the product carried a beta label.